**Q: Do I need to run `/voice` each time I start Claude Code? I'd prefer to keep tap mode in a config file.**

You don't need to repeat it, since Claude Code voice dictation stays on from one session to the next. You can also skip the command and configure dictation in your user settings file through the `voice` object:

```json
{
  "voice": {
    "enabled": true,
    "mode": "tap"
  }
}
```

This example enables dictation in tap mode, where one tap starts recording and a second tap sends the prompt. The other mode is hold, the push-to-talk default that records while you keep the key pressed.